Mei has written a script that creates a machine on her cloud account, and she wants it called automatically whenever a Claude Code cloud session is waiting with nowhere to run. She is looking for the process that does the calling.

That process is the orchestrator in Claude Code self-hosted environments, a public beta on Team and Enterprise plans that an Owner enables. The orchestrator polls Anthropic for spawn requests and runs a hook for each, so that one runner boots per session. It needs two inputs: the environment secret and a hooks directory.

```bash
claude self-hosted-runner orchestrator \
  --environment-secret-file /etc/claude/environment-secret \
  --hooks-dir /etc/claude/hooks
```

The directory given to `--hooks-dir` must contain an executable script called `spawn-runner`. Mei therefore saves her script as `/etc/claude/hooks/spawn-runner`, makes it executable, and then starts the orchestrator with the command above.